**Which fields go into a basic Claude request object in C#, and which method sends it?**

The request object is `MessageCreateParams`, from the `Anthropic.Models.Messages` namespace of the Anthropic C# SDK. A single-question call fills in three properties: `Model` names the Claude model, `MaxTokens` sets the token limit, and `Messages` holds a `UserMessageParam` with your question. `client.Messages.Create` sends it, and you `await` the result.

```csharp
using Anthropic;
using Anthropic.Models.Messages;

AnthropicClient client = new();

var parameters = new MessageCreateParams
{
    Model = "claude-opus-5-6",
    MaxTokens = 16000,
    Messages = [new UserMessageParam { Content = "What is the capital of France?" }]
};
var response = await client.Messages.Create(parameters);
```

The beta namespace defines its own `MessageCreateParams` for `client.Beta.Messages`, so match the `using` to the client path you call.